Marta runs onboarding at a warehouse. She has one printed page explaining the loading-dock procedure, with a labeled floor diagram and tiny captions, and she retypes it three ways by hand for drivers, pickers and shift leads.

Claude Opus 5.5 in Claude Cowork suits this job. It reads a photographed or scanned page closely enough to pick up small text, diagram labels and captions, then returns a finished file for each audience. Marta attaches a photo of the page, adds the objectives the guides should meet, and describes in her prompt how the three versions differ.

The same approach covers a lesson at three reading levels, a training doc for different experience levels, or customer docs written for different audiences. Marta's case, onboarding guides for different roles, is one of these uses.